**Go developer here. Does Create Workspace accept the bucket settings, and is the bucket live as soon as the call returns?**

It accepts them, but the bucket isn't live immediately. For Enterprise Frontier Safeguards (EFS, in beta), put the same `inference_data_privacy` settings that an attach request uses into the Admin API's Create Workspace request. The name is `InferenceDataPrivacy` in Go and C#, and `inferenceDataPrivacy` in Java and PHP. Its value has this shape in JSON:

```json
{
  "safeguards_storage": {
    "type": "external",
    "external_storage_id": "estrg_01SDCCSbTxrXDpWc1phhtcfK"
  },
  "human_review": {"type": "disabled"}
}
```

The workspace is created with your customer-owned bucket attached, and it uses EFS even if your organization has Legacy Zero Data Retention (ZDR). The attach still doesn't take effect right away, so send only test requests with no sensitive data until you have confirmed it.